**I figured the poller exports everything my spawn script needs. Is it all just there in the environment?**

Not all of it. A spawn script for self-hosted Claude Managed Agents sandboxes (beta) draws its values from three places:

1. **The poller.** `ant beta:worker poll --on-work` sets `ANTHROPIC_SESSION_ID`, `ANTHROPIC_WORK_ID`, `ANTHROPIC_ENVIRONMENT_ID`, and `ANTHROPIC_ENVIRONMENT_KEY`.
2. **You.** `ANTHROPIC_BASE_URL` shows up only when you have set it on the poller's host.
3. **Standard input.** The claimed work item arrives as JSON, and the script pulls the session's secret out of it.

The third source takes two lines in Anthropic's example:

```bash
ANTHROPIC_WORK_SECRET="$(jq -r '.secret // empty')"
export ANTHROPIC_WORK_SECRET
```

Forward the secret into that session's sandbox, and leave `ANTHROPIC_ENVIRONMENT_KEY` on the host.